**Writing Go against the Admin API. How do I mark an external key as belonging to a single EFS customer, and do I attach it right after?**

Set the customer's user profile ID on the key, and hold off on attaching. For Enterprise Frontier Safeguards (EFS) on Claude Platform, you create and validate the external key as usual, add the user profile field, and stop before the attach step. The field's name varies by SDK:

| Language | Field |
| --- | --- |
| Go, C# | `UserProfileID` |
| Java | `userProfileId` |
| PHP | `userProfileID` |
| Default name | `user_profile_id` |

The key is used later, when you create the customer's linked workspace and pass it as `external_key_id` (`ExternalKeyID` in Go). Confirm that the customer owns the key before registering it, since Anthropic doesn't check.